Consider someone who holds an Owner role in a parent organization and tries to open **Security Center** in claude.ai for an organization beneath it. Unless that person also has a role with access in the lower organization, the page stays out of view. What counts for the Security posture page is the role held in your own organization, and members whose roles there grant no access do not see it.